A `CLAUDE.md` in a subdirectory of your working directory loads on demand in Claude Code instead of at launch. For that reason it isn't shown under **Memory files** in `/context all`. When it does load, the terminal prints a `Loaded` line with its path. To test a new one, create the file from your shell rather than having Claude write it, and then ask Claude to read a file in that subdirectory.